The PubMed MCP server is available at `https://pubmed.mcp.claude.com/mcp`, and developers can call it programmatically through Claude's Messages API by using the MCP connector. Two things are required: an Anthropic API key and this beta header.

```
anthropic-beta: mcp-client-2025-11-20
```

With those in place, an application can use PubMed search over biomedical literature as part of its requests to Claude.